Last week Ingrid, who looks after a university lab's weather-data MCP server, replaced her signing keys and chose a different key type this time. Since then every attempt to log in and publish has failed, and she has simply been running it again.

Retrying cannot help while the domain still advertises the old algorithm. With domain-based authentication for the official MCP Registry (currently in preview), a keypair regenerated under a different algorithm requires updating the published proof record (`v=MCPv1; k=...; p=...`) before the next `mcp-publisher` login.

Where she edits depends on her method. For `login dns`, she updates the TXT record at the exact domain passed to `--domain`, then allows for DNS propagation and cached responses. For `login http`, she updates the `mcp-registry-auth` file under `/.well-known/`. The login command's `Expected proof record:` line, freshly printed with the new key, shows what to compare against, and `--algorithm` must match the new `k=` value.